One line for "google" and one for "microsoft": that is how a ski-resort software vendor's config records which models may receive a per-task token allowance in its staffing agent. A reviewer asks whether a single line per vendor is enough.

The allowance is a task budget, an advisory token total for an agentic loop (beta, Messages API, `output_config.task_budget`, header `task-budgets-2026-03-13`). For Google, one line works, because Claude Models on Google Cloud (Anthropic managed) and Claude Models on Google Cloud (Google managed) list identical models.

Microsoft needs two lines. Microsoft Foundry (hosted on Azure) lacks eight models that Microsoft Foundry (hosted on Anthropic) lists:

- Claude Fable 5.2, Claude Fable 5.1 and Claude Fable 5
- Claude Mythos 5.2, Claude Mythos 5.1 and Claude Mythos 5
- Claude Opus 5.6
- Claude Opus 4.7

The vendor splits the Microsoft entry by hosting and leaves those eight out of the Azure one.